"Where exactly do I type it?" asks a data analyst who has copied down the ID of his preferred cloud environment and wants Claude Code's cloud sessions from the command line to use it by default.

He has two routes. The easier one is the `/remote-env` command in Claude Code. When he picks an environment there, Claude Code writes the `remote.defaultEnvironmentId` key into his user settings, `~/.claude/settings.json`, so he never edits the file.

The other route is editing `settings.json` by hand. Although the setting's name contains a dot, the JSON is nested: an object called `remote` holds a `defaultEnvironmentId` string. This example selects an Anthropic-hosted environment, recognizable by its `env_` prefix:

```json
{
  "remote": {
    "defaultEnvironmentId": "env_0123abcd"
  }
}
```

Either way, the value becomes the default for cloud sessions he creates from the CLI, such as with `claude --cloud`.